**The authentication history page**

The authentication history page in the Claude Console (https://platform.claude.com/keys/workload-identity?tab=history) lists recent token exchange attempts for Workload Identity Federation, the Claude Platform feature that exchanges an identity provider's JWT for a short-lived Anthropic token. For these attempts it shows the issuer and federation rule that Anthropic evaluated, the JWT claims that it inspected, and the validation step that failed. Open it first when an exchange is denied, because those details usually remove the need to check the JWT by hand.